Uploading skills, creating leaf workers and calling `POST /v1/agents` with the resolved config is the job of `deploy-managed-agent.sh` in Anthropic's anthropics/financial-services repository. When `ANTHROPIC_API_KEY` and `PORTFOLIO_MCP_URL` have been exported, running the script from `managed-agent-cookbooks/valuation-reviewer` with the right slug does this for one particular agent:

```bash
export ANTHROPIC_API_KEY=sk-ant-...
export PORTFOLIO_MCP_URL=...
../../scripts/deploy-managed-agent.sh valuation-reviewer
```

That slug, `valuation-reviewer`, selects the Valuation Reviewer managed-agent template.